**Q: So Notion's Meeting Intelligence skill is the know-how, and a separate Notion connection does the actual searching and page creation?**

Yes, that matches how Anthropic describes it in "Extending Claude's capabilities with skills and MCP servers." Notion's Meeting Intelligence skill is built for meeting prep, and it defines which pages to search, how to structure outputs and what sections to include. It works with a Notion Model Context Protocol (MCP) connection, which searches, reads and creates pages. Anthropic presents meeting prep as a multi-step process that people end up re-explaining every time: context has to be pulled from project docs, previous meeting notes and stakeholder info, then synthesized into a pre-read and an agenda.